Last week Ingrid, an HR coordinator, clicked through the Skilljar import on Claude Academy. Today she returns, notices the "Import your Skilljar progress" banner has vanished, and fears the import failed or was undone. The missing banner is expected behavior. After a learner has imported history from anthropic.skilljar.com, Anthropic's old course site, Claude Academy doesn't show the banner again. The place to check is the Your learning page, where her imported courses are listed and where her old certificates appear as completion badges with their original dates.